**I'm new to binder design and working through Binder Gauntlet. The skill mentions "controls". What are they, and do I launch a separate job for each?**

The `binder-gauntlet` skill, part of the Binder Gauntlet guide in Anthropic's anthropics/life-sciences repository, asks for three structural controls. One is the binder folded by itself, one is a shuffled-sequence control, and one is the target's natural partner, used as a positive reference. The step catalogue handles them as additional runs of step 3, complex re-prediction with a structure predictor, fed by small FASTA sequence files.

Don't give each control its own run. Batch them together. That matches the catalogue's general batching rule, which rests on the fact that loading a model takes longer than scoring one more complex, and that on a cluster each job also pays for scheduling and image start-up.